Marcus maintains an internal usage dashboard that groups Claude's agent work by the email address of whoever requested it. After a contractor left the company, her past requests fell into a blank bucket, and Marcus assumed the attribution was lost.

It is still there. His data comes from the Compliance API's List remote sessions endpoint (`GET /v1/compliance/apps/sessions/remote`), covering Cowork sessions in Anthropic-managed cloud environments. The `started_by_user` object names the person who initiated an agent-owned session. When that initiator is no longer a member of an organization the key may read, the object is still populated: `email_address` becomes null, and `id` remains set so that attribution is preserved.

```json
"started_by_user": {
  "id": "user_01A0000000000000000000000",
  "email_address": null
}
```

Grouping on `started_by_user.id` keeps the contractor's sessions together. A wholly null `started_by_user` means something else: a user-owned session, or an agent session with no human initiator.